**I recall Anthropic's modernization playbook mentioning Bedrock and Vertex as secure ways to deploy, plus audit logging. Am I remembering correctly?**

You are. Anthropic's Code Modernization Playbook says that integration with secure cloud enterprise AI deployments, naming Amazon Bedrock and Google Vertex AI, gives organizations flexibility while maintaining security standards. On governance, it says comprehensive audit trails and role-based access controls, which grant permissions according to a person's role, are how agentic coding tools maintain governance and compliance requirements. Both points sit in the playbook's "secure by design" criterion, one of the capabilities it recommends assessing when choosing an agentic coding solution for modernizing legacy code.